**I cloned a team repo, started Claude Code, and got a dialog asking me to approve a list of files. What is it, and what if I say no?**

That's the approval dialog for external imports. Project-level memory files such as CLAUDE.md can pull in other files with `@path` syntax, and an import is external when its path resolves outside your working directory. Claude Code lists those files the first time you start an interactive terminal session in such a project. The purpose is to protect you from files that other people commit to a shared project.

Declining leaves those imports disabled, and Claude Code doesn't show the dialog again, so read the list before you answer.